Before a shell command or a web request made through Claude Code's tools carries the user's account email address out to the network, Claude Code asks first. This behavior arrived on November 3, 2026, when Claude Code 2.1.317 added a check on web and shell tool calls for that email address.